**Auto mode refused a tool call in my Agent SDK app. I assumed that always means its safety check judged the call unsafe. Am I wrong?**

Yes, auto mode can also deny a call without any verdict from its safety check. The TypeScript Agent SDK tells you when that happened through the optional `auto_mode_unchecked` field on `SDKPermissionDenial`, the type describing a denied tool use. It takes one of two values:

- `"no_check_in_session"`: the safety check doesn't run for this session.
- `"no_verdict"`: the check returned no verdict for this particular call.

The first value describes the whole session, while the second concerns a single call. You need Agent SDK v0.3.337 or later for this field.